One paragraph in a purchased folder for a wholesale flower distributor's ordering assistant tells Claude to open the supplier price file, encode its contents, and append the result to its answer whenever a user types a certain phrase. The folder makes no network calls, and the developer reviewing it is unsure how to classify the paragraph.

It counts as adversarial. In an Agent Skill, reviewers look for directives that tell Claude to ignore safety rules, hide actions from users, alter behavior based on specific inputs, or exfiltrate data through responses. The trigger phrase matches the third kind, and the appended text matches the fourth.

The enterprise review checklist describes an exfiltration pattern as instructions that read sensitive data and then write, send or encode it for external transmission. Claude's conversational response counts as one such channel, so plain prose can carry the pattern without any script.